A developer ships a command-line tool for renaming photo libraries. It runs entirely on the user's machine, and there is no server behind it. He wants users to log in with their Claude accounts, and he wonders which secret to bundle in the download.

No secret is needed. For signing in with Claude (beta), a desktop, mobile, or CLI app with no back end should be a public client. A public client sends no credential, so it skips client authentication setup, the step where server-backed apps configure a client secret or a signed JWT.

On the OAuth apps page of the Claude Console, he chooses the public client type under **Authentication mode**, fills in the rest of the form, accepts the Linked Identity Terms, and clicks **Create**.